cURL can create a `wag` credential, used by workload authorization grants in Claude Managed Agents (Claude API beta, by request), with a POST to the vault's `credentials` path. The bearer token below comes from CLI sign-in, though any supported credential works in that header.

```bash
curl --fail-with-body -sS \
  https://api.anthropic.com/v1/vaults/vlt_011CZkZDLs7fYzm1hXNPeRjv/credentials \
  -H "Authorization: Bearer $(ant auth print-credentials --access-token)" \
  -H "anthropic-version: 2026-10-21" \
  -H "anthropic-beta: managed-agents-2026-04-01" \
  -H "content-type: application/json" \
  -d '{"display_name": "Tickets", "auth": {"type": "wag", "mcp_server_url": "https://mcp.example.com/mcp", "scope": "tickets:read"}}'
```

Substitute your own vault ID, server URL and scopes.